**For a science lesson, k12-lesson-plan-creation should pull learning components and a standards progression the way it does for math, correct?**

No. The Learning Commons Knowledge Graph reference for the `k12-lesson-plan-creation` skill, in Anthropic's k12-teacher-skills repository, says that `find_learning_components_from_standard` and `find_standards_progression_from_standard` do not return data for science standards, and it tells Claude not to call them.

Science lessons have three available tools: `find_standard_statement`, `find_curriculum_lessons` and `find_materials_for_lesson`. The first resolves the standard, the second locates an OpenSciEd lesson for it, and the third fetches that lesson's activity materials. Both excluded tools do appear in the skill's Mathematics sequence, which may be where the expectation comes from.